To give Claude in Claude Code the live diagnostics and go-to-definition that an editor has, run a language server through a code intelligence plugin. Two things change when the server is up: Claude learns of errors and warnings after its own edits, and it can navigate code by symbol. The setup needs the language server binary on your machine plus the plugin for that language, such as `pyright-lsp` for Python. Cloud sessions get neither benefit, because plugin language servers aren't started in them; use a terminal session.